`has_more`, `last_id` and `after_id` drive the paging in a scheduled read of Security posture activities from Anthropic's Compliance API Activity Feed. The loop queries the last 4 hours, stores each activity with an unseen `id`, ends when `has_more` is false, and otherwise passes `last_id` as `after_id`. Schedule it as often as your alerts need, for example every 5 minutes.

```text
query = activity_types[]=org_security_control_attestation_updated
      & created_at.gte={now - 4 hours}
      & order=asc
      & limit=5000
cursor = null
loop:
  if cursor is null:
    page = GET /v1/compliance/activities?{query}
  else:
    page = GET /v1/compliance/activities?{query}&after_id={cursor}
  for activity in page.data:
    if activity.id is not in stored_ids:
      store(activity)
      add activity.id to stored_ids
  if not page.has_more: break
  cursor = page.last_id
```